**SSH sessions and disconnection in Claude Desktop**

An SSH session is a session in the Claude Desktop Code tab that runs over SSH, one of the options alongside running on your machine or in the cloud. A task in an SSH session can keep going while Desktop is disconnected. There is a limit to plan around: with a Claude account, the task can stop when its sign-in expires, so being disconnected for a long time doesn't guarantee that the task finishes.